Furniture retailers embed an assembly-help widget that gets its answers from Claude Models on Google Cloud (Google managed). The vendor has just created a Google Cloud project for a new batch of retailers and is about to deploy code that labels each request by retailer.

The label is a user profile ID, which attributes a request to an end customer, and the project needs preparation before sending any:

1. If the vendor offers zero data retention (ZDR), review how to keep ZDR off a Google Cloud project before linking one that serves end customers who aren't eligible.
2. Link the project to the organization that creates the user profiles. Every project that sends IDs needs its own link.
3. Tell the Anthropic account team which projects were linked.

Confirm the target organization first, since you can't unlink a project yourself.